**Tunnel hostnames for an OAuth authorization server**

A tunnel hostname in Claude Enterprise combines a route's name with the tunnel domain shown on the MCP tunnel's page in claude.ai. A route named `auth` that points to your OAuth authorization server gives a URL such as:

```
https://auth.abc123.tunnel.anthropic.com
```

No port appears in the URL, and this route doesn't need a connector. Both methods for OAuth sign-in through an MCP tunnel, Tunnel OAuth configuration and split metadata, depend on having the route.